# Required and optional `browser_state` blocks: a lesson in two groups

Claude's browser use tool (`browser_toolset_20260801`) is a client toolset for the Messages API: your application runs each member call in its own browser and returns a `tool_result`. Tab information travels in a `browser_state` content block, which the API converts into text for Claude. How you use the block depends on which group the member belongs to.

**Tab-management members.** A successful `new_tab`, `switch_tab`, `close_tab` or `list_tabs` result consists of exactly one `browser_state` block. When Claude sends several calls in one turn (a batch), each successful call from this group needs a block of its own, even if an earlier result in that turn already described identical tabs.

**All other members.** For `navigate`, `left_click`, `read_page` and the rest, the block is optional. Send it in any of these situations:

- A tab opened or closed.
- A different tab became active.
- A tab's title or URL changed.
- The call has `state_changes` (side effects such as an opened tab or a download event) to report.

Whenever you send it, `tabs` holds the complete list of open tabs. Within a batch, the block belongs on the result of the call that was running when the change happened.

What Claude reads on these results is a footer headed `Tab Context`. If a result has text as well as the block, the API adds the footer below your text with a blank line between them (a few results, such as `zoom`, never get one), which spares Claude a `list_tabs` call. Writing that footer is the API's job; your executor supplies only the structured data.

Sending the block more often than necessary is harmless. The API deduplicates the footer, so tab state that matches what was already rendered produces no repeat text on later results.